**I want the end product of my Claude Managed Agents run to be something my team can review on GitHub as a PR. What pieces does that take?**

It takes a mounted repository plus GitHub MCP server access. The `github_repository` session resource, which clones the repo into the container, covers files and git only, so the pull request has to come from a tool on GitHub's MCP server.

With both in place, the agent works in three steps:

1. It edits files in the mounted repository.
2. It pushes a branch through `bash`, authenticated by the git proxy with the resource's `authorization_token`.
3. It opens the pull request with the MCP `create_pull_request` tool, authenticated by a credential from the vault attached to the session.

Without MCP server access, the agent can get no further than step 2.